In a hand-written Claude API loop, a tool's JSON Schema sits in an `input_schema` dictionary and the code that executes the tool sits somewhere else. The Anthropic Python SDK can instead derive the schema from the function's signature, keeping both in one place and making the function runnable by the tool runner (`client.beta.messages.tool_runner()`, in the beta namespace). One line above the function does this, the `@beta_tool` decorator:

```python
import json

from anthropic import beta_tool


@beta_tool
def list_calendar_events(date: str) -> str:
    """List all calendar events on a given date.

    Args:
        date: Date in YYYY-MM-DD format.
    """
    return json.dumps({"events": []})
```